A Claude Code user on Microsoft Foundry starts on Sonnet 5.6 as the account-type model, while users on Google Cloud's Agent Platform, Claude Models on Google Cloud (Anthropic managed), or Claude Platform on AWS start on Opus 5.6. Bedrock users usually get Opus 5.6 too, though Mantle, or a region that keeps an older version, means an earlier Opus. Behind a Claude apps gateway, the gateway chooses which Opus or Sonnet version is used. Each of these provider-specific choices is what the `default` model setting selects.